While assembling a LlamaIndex pipeline that reads screenshots into typed records, a freelance data consultant cannot see where to tell it that Claude should be the one looking at the pictures.

The answer appears in the Claude Cookbook's LlamaIndex multi-modal notebook, dated March 8, 2024. He first creates an instance of `AnthropicMultiModal`, LlamaIndex's Python class for Anthropic image understanding, which the notebook configures with `max_tokens=300`. That instance then goes into `MultiModalLLMCompletionProgram.from_defaults` under the `multi_modal_llm` argument:

```python
from llama_index.core.program import MultiModalLLMCompletionProgram
from llama_index.multi_modal_llms.anthropic import AnthropicMultiModal

anthropic_mm_llm = AnthropicMultiModal(max_tokens=300)
llm_program = MultiModalLLMCompletionProgram.from_defaults(
    output_cls=TickerList,
    image_documents=image_documents,
    prompt_template_str=prompt_template_str,
    multi_modal_llm=anthropic_mm_llm,
    verbose=True,
)
```

`MultiModalLLMCompletionProgram` is the LlamaIndex program that produces structured output from an image. `TickerList` is the notebook's Pydantic class for stock trades, while `image_documents` and `prompt_template_str` hold the image and the prompt. The Anthropic class comes from the `llama-index-multi-modal-llms-anthropic` package.